Posting results back to an agent requires authorization, yet the worker host that posts them never has to hold your Claude API key. In Claude Managed Agents (beta), a self-hosted sandbox worker that serves custom tools (tools implemented in your code) answers each call with `user.custom_tool_result`. The credential that permits it to do so is the environment key.